**The quiet-step counter in a Claude Sonnet 5.5 harness**

A quiet-step counter tracks consecutive tool-calling steps in which Claude Sonnet 5.5 gives the user neither text nor a progress update. The harness (the code running the agent loop) keeps it. After several such steps, five for example, the harness appends a one-turn reminder after the newest tool results, sent as a turn-scoped system message (in beta):

```text
The user hasn't heard from you in a while: say in a few words what you're doing, then continue.
```

Give up after two or three reminders if silence persists. Frequent harness text following tool results can look to the model like prompt injection.